"Faster is welcome, but not a cent more per lookup," says the owner of a garden-center plant-care bot on the Claude API. When testing ends, the developer is puzzled that the report's two result columns hold the same setup and suspects a bug.

Nothing is broken. A measured latency search, which weighs many speed changes on an eval, reports two results: the fastest eligible configuration costing no more per task than the baseline (the current setup), and the fastest eligible one overall. Eligibility includes sitting within the cost limit per task. When that limit is no higher than today's cost, every eligible configuration already costs no more than the baseline, so both picks come from the same pool and are the same configuration. The report says plainly that one configuration is both results. The two can differ only when the limit is above today's cost.